**Encrypting labels and Claude's blocked labels list**

Labels that encrypt content need their own entries on Claude's blocked list. With sensitivity label blocking, in beta for Enterprise plans, an Owner or Primary Owner chooses the Microsoft Purview sensitivity labels Claude shouldn't work with under "Blocked sensitivity labels." Each encrypting label the organization wants blocked should be added there. The encryption alone shouldn't be relied on to keep the content from Claude.